Tokenization, the step that divides text into the tokens a model counts, works the same way on Claude Haiku 5.5 as on Claude 4.7 and later models, because they all use one newer tokenizer. Claude Haiku 4.5 counts differently: identical input text comes to approximately 30 percent more tokens on Claude Haiku 5.5, with the precise amount set by the content. The structure of Claude API requests and responses doesn't depend on which tokenizer a model has.